A `cache_control` breakpoint, the marker that tells Claude API prompt caching where a cacheable prefix ends, searches backward for an earlier cache entry it can reuse. The search covers at most 20 positions. When one conversation turn adds more than 20 positions of content, such as a long sequential tool loop or many text and image blocks, the previous request's entry falls outside that range. The next request's breakpoint does not find the entry, and the miss is silent.